`environments.create`, `environments.update`, `environments.archive` and `environments.delete` are IAM permissions for managing environments on Claude Models on Google Cloud (Anthropic managed). In that order, they authorize `POST /v1/environments`, `POST /v1/environments/{environment_id}`, `POST /v1/environments/{environment_id}/archive` and `DELETE /v1/environments/{environment_id}`. The only predefined roles that hold them are Admin (`roles/claude.admin`) and User (`roles/claude.user`). Those roles share the read-only pair, `environments.get` and `environments.list` (`GET /v1/environments`), with Viewer (`roles/claude.viewer`).